# Required, Degrades, Optional: comparing fields in the geometry estimate

The geometry estimate contract of the claude-for-manufacturing plugin (GitHub repository anthropics/claude-plugins-official) describes a part as the plant would make it, and it labels each field with a behavior. The required core is what a person reading a print can fill in.

| Field | Behavior | Content |
|---|---|---|
| Stock `material`, `source_ref` | Required | Material as the drawing states it, and its reference |
| `operations` | Required | The plant's proposed way to make the part |
| Stock `form`, `size`, `fit_check` | Degrades, may be null | Bar, plate, round or casting; size with units; the fit check |
| `setups` | Degrades | `setup_seq`, `faces` reached, `fixture_note`, `machine_class` |
| `bodies_before`/`bodies_after`, `sketches_before`/`sketches_after`, `checked_at` | Degrades, may be null | Before-and-after lists and a zoned timestamp inside `document_integrity`; body names are as Fusion listed them |
| `cost_down_proposals` | Optional | `idea`, `why`, `what_it_would_change` |

When `fit_check` is present, it holds `part_envelope`, `cleanup_allowance` with its unit and origin, a boolean `fits`, and a `flag` that names what does not fit or what fits only without cleanup.

Setups and operations differ in behavior but share two field names. An operation's `setup_seq` is null when the operation is off the machine. A setup's `machine_class` is a class from the `### Machining data` section of the Plant context, or the class as named if that section is absent. Operations also list `op_seq`, `description`, `features`, `outside_process`, `assumptions` and `source_ref`, and they become hours only after confirmation at Gate 3, the estimator's approval step.

Cost-down proposals carry a restriction of their own: they stay internal, off the customer quote and never offered to the customer. Sending a design change back would be a separate workflow with its own gate, which is not built.